`CLAUDE_CODE_DISABLE_BACKGROUND_TASKS`, set to `1` in Claude Code's managed settings, prevents a hook behavior that Claude Desktop v20.24353.0 (2027-01-05) introduced in Code sessions for third-party (3P) deployments. If the user writes while a command runs, a `PostToolUse` hook on Bash can run before the command ends and gets no output. The setting has a cost: it keeps commands and subagents in the foreground. When it is the first managed setting, it can turn off other policies, so the administrator should follow "Add a key to Claude Code managed settings".